**Q: I'm new to the Claude Admin API and I'm writing a script that adds values to our project tag keys. What kind of key should it authenticate with?**

The Add Project Tag Value endpoint (`POST /v1/organizations/apps/project_tag_keys/{project_tag_key_id}/values`) accepts an organization-level Admin API key that has the `write:project_tags` scope. Check both properties: the key must be an Admin API key at the organization level, and its scopes must include `write:project_tags`. A curl request passes it as `-H "Authorization: Bearer $ANTHROPIC_API_KEY"`.

Besides the credential, your organization needs access to project tags, whose Admin API is in beta for eligible Claude Enterprise organizations, and each request must carry `anthropic-beta: ce-project-tags-2026-10-09`.